A technical writer notices that the front page of the Anthropic SDK for Python repository holds little beyond installation and a short example. She considers adding a usage section, along with links to a few helpful pages and to the repository's own guides.

The CLAUDE.md guide in anthropics/anthropic-sdk-python says to keep documentation out of `README.md`. Contributors don't add documentation there. They also don't add links to individual docs pages or to the Markdown guides in the repository. The only documentation link in `README.md` is the one to the docs site.

The guide names the place where such writing belongs: documentation goes on platform.claude.com/docs. Her usage section is material for that site, and her list of links to particular pages and guides stays out of `README.md` altogether.